To predict what retiring an agent or environment does to traffic in Claude Managed Agents, separate the sessions that exist from the ones not yet created. The first group continues. The second group can no longer reference the retired resource. The operation with this effect is archiving, invoked as `.archive()`, and it is irreversible. On a production agent or environment it cuts off every future session that would have used that resource, so it is reserved for cases where the user explicitly requests it.